**Q: I'm browsing Anthropic's knowledge-work-plugins repo on GitHub and I want customers to be able to share a web page with our support staff. Does the Zoom plugin cover anything like that?**

Yes. The Zoom plugin lives under `partner-built/zoom-plugin` in the `anthropics/knowledge-work-plugins` repository, and it includes a skill named `cobrowse-sdk`. That skill has a "Get Started" reference, at `skills/cobrowse-sdk/references/get-started-official.md`, which explains how to set up collaborative browsing on a website. It does this by walking through integration of the Zoom Cobrowse SDK for customer-initiated sessions, where the customer starts the session from your site. The Zoom plugin as a whole is a Claude plugin for planning, building, and debugging Zoom integrations, and the reference points to Zoom's own docs at https://developers.zoom.us/docs/cobrowse-sdk/get-started/.